**Got the ID. Now what writes the bytes?**

*Python. I have a list of file IDs from an Agent Skills response. Shortest path to files on disk?*

Two Files API calls and one method per file. `client.files.download(file_id=file_id)` fetches the content of the Skill-generated file, and the object it returns has a `write_to_file(...)` method that saves it. For the name to save under, read `filename` from the file's metadata:

```python
client = anthropic.Anthropic()

for file_id in file_ids:
    file_metadata = client.files.retrieve_metadata(file_id=file_id)
    file_content = client.files.download(file_id=file_id)
    file_content.write_to_file(file_metadata.filename)
    print(f"Downloaded: {file_metadata.filename}")
```

In this Anthropic Python SDK snippet, `file_ids` holds the `file_id` values taken from the code-execution tool result blocks of the Claude Messages API response.